**Claude Code 2.1.327: commits and secrets**

Claude Code 2.1.327 improved how commits are handled on newer models and in PowerShell. In those cases, Claude is now told not to commit files that likely contain secrets. The changelog entry describes an instruction given to Claude, and it says "newer models" without listing which ones.